**Can someone on the free claude.ai plan use Claude Code?**

No, Claude Code access isn't part of the free claude.ai plan. A person on that plan has two routes. One is to get an account type that qualifies, meaning Console, Enterprise, Team, Ultra, Max, or Pro. The other is to go through a third-party API provider like Microsoft Foundry, Amazon Bedrock, or Google Cloud's Agent Platform, which can also be used with Claude Code.